# Annotated Python: what a transcript fetcher does with a failed response

A worker collects messages from remote sessions (sessions that run in the cloud) through the Claude Compliance API. The Python function below picks the next action after an error. The worker supplies the HTTP status, the parsed body and whether it knows the session to be `pending`.

```python
def next_action(status: int, body: dict, session_is_pending: bool) -> str:
    error = body["error"]
    if status == 403 and error["type"] == "permission_error":
        return "halt_and_replace_key"
    if status == 404:
        if error["message"] == "Not found":
            return "check_key_and_path"
        if session_is_pending:
            return "try_later"
        return "drop_id"
    return "handle_elsewhere"
```

**The 403 branch.** Session reads belong to the group of endpoints that accept `read:compliance_user_data` or `read:org_audit`. The group also covers chats, messages, files, artifacts, projects, organization users, user preferences and group members. A key with neither scope sees a message like `Missing required scopes. Got: ['read:compliance_activities'] Needed one of: ['read:compliance_user_data', 'read:org_audit']`. Resending with the same key changes nothing.

**The `pending` branch.** Provisioning comes before any transcript exists, so the messages endpoint of a `pending` remote session answers 404 until the session starts. Dropping the ID at this point would lose a session that has yet to run.

**The final 404 branch.** A message that names a resource or its type says the ID does not exist or has been deleted. For an ID the worker saw earlier, the usual reading is that the content is gone, since deletes through this API are permanent. A delete call or a retention policy is the cause. A worker extended to files or artifacts has one more cause to consider, which is a user deleting the chat in claude.ai.